The invites resource of the Claude Admin API follows an invitation from sending to withdrawal:

```
POST   /v1/organizations/invites               invite a person
GET    /v1/organizations/invites               list invites
GET    /v1/organizations/invites/{invite_id}   read one invite
DELETE /v1/organizations/invites/{invite_id}   withdraw it
```

The two reads track status, and withdrawal applies before the invitation is accepted. In a Claude Enterprise (claude.ai) organization, `read:members` covers the reads and `write:members` covers the writes. Claude Console organizations call these same endpoints.